**1-hour cache duration as an alternative to frequent pre-warming**

The 1-hour cache duration (`"ttl": "1h"`) is the longer of the two prompt cache lifetimes on the Claude Messages API; the default is 5 minutes. It is the recommended option for pre-warmed prompts when the gaps between user requests are longer than the default covers, in place of sending a `max_tokens: 0` pre-warm request every 5 minutes. A prompt that is used more often than every 5 minutes should stay on the 5-minute cache, which keeps refreshing at no additional charge.